**Q: Isn't there a beta flag that lifts the 128K output ceiling on any recent Claude model? I'd like it for Mythos 5.**

The flag exists, but it is narrower than that. The beta header `output-300k-2026-03-24` allows up to 300k output tokens, on the Message Batches API, for these nine models:

- Claude Opus 5.5, Opus 5, Opus 4.8, Opus 4.7 and Opus 4.6
- Claude Sonnet 5.5, Sonnet 5 and Sonnet 4.6
- Claude Haiku 5.5

Claude Mythos 5 is not among them. Its stated max output is 128K tokens, the synchronous Messages API limit. If one response has to run past that length, use a model from the list, submit the request as a batch, and include the beta header.